**What's the event name for "someone changed which CAs our MCP tunnel trusts"? This is Claude Enterprise, and we pull from the Compliance API.**

There are two activities, one for each direction:

| Activity | Meaning |
| --- | --- |
| `tunnel_certificate_added` | A certificate authority (CA) was added to the tunnel |
| `tunnel_certificate_revoked` | A CA was revoked |

Alert on both. These CAs are what Anthropic verifies your proxy's server certificate against, so an attacker who holds a connect token and a setup token can add their own CA and run a proxy that Anthropic trusts. Anthropic won't email you about either change. Pair the alerts with a scheduled comparison of your installs' CA fingerprints against **Certificates** on the tunnel's page.